`"status": "active"`, sent to `POST /v1/organizations/api_keys/{api_key_id}` in the Admin API, enables an API key in a Claude Console organization. The dedicated `enable` path does the same job:

```
POST /v1/organizations/api_keys/{api_key_id}          with "status": "active"
POST /v1/organizations/api_keys/{api_key_id}/enable
```

Both forms are sensitive actions, a class of requests that can change access, weaken protections or move data. Either one needs an access token with the `org:admin` scope by default.